**Exercise: find where two organizations differ**

*Task.* You hold two responses from the Compliance API's Security posture endpoint, one per linked organization, plus each organization's effective settings as a list of entries that have a `name`. Write Python that pairs the controls and finds the setting entry behind each.

*Think first.* Which field pairs controls safely? Which field leads to a comparable value?

*Solution.*

```python
def index(posture, settings):
    by_name = {s["name"]: s for s in settings}
    return {c["id"]: by_name.get(c["setting_name"])
            for c in posture["controls"]}

a = index(posture_a, settings_a)
b = index(posture_b, settings_b)
for control_id in a.keys() & b.keys():
    print(control_id, a[control_id], b[control_id])
```

*Why `id` is the key.* A control's `id` is the same in every organization and never changes. Its `display_name`, such as "Directory sync (SCIM)" for `directory_sync_enabled`, is English text that may be reworded. `setting_name` also fails as a key, because two controls can point to the same one.

*Why `.get` is used.* A control that reads no effective setting has a `null` `setting_name`, and a non-null name can still match nothing. Both cases give `None` here, which means "no entry to compare."

*Why the display values are ignored.* `current_value` and `desired_state` are display text with changeable wording. The lookup has to use the effective settings of the same organization as the posture response.

*Limits of the output.* The endpoint evaluates controls when each request is made, so each response reflects the moment of its own call. It also covers most of an organization's security controls rather than every one, so the comparison is not exhaustive.